A developer publishes an open-source chat widget that runs under each adopter's own API key. For one adopter, turns fail with `thread_unsupported_request`, and the developer would rather the chat carry on than stop.

The widget uses the SDK helper for message threads, a beta Claude Messages API feature that keeps conversations briefly on the server. The API can refuse threads, for example for an organization with HIPAA readiness enabled. By default that error reaches the calling code. One creation option makes the helper send its requests without `thread` instead. In Python (`anthropic` 2.2.0 or later), with Claude Opus 5.6:

```python
import anthropic

client = anthropic.Anthropic()

thread = client.beta.messages.thread(
    model="claude-opus-5-6",
    max_tokens=16000,
    unsupported_request_behavior="continue_unthreaded",
)
```

The TypeScript spelling (`@anthropic-ai/sdk` 1.2.0 or later) is `unsupportedRequestBehavior: "continue_unthreaded"`. The refused turn and every later one then go out without `thread`.